`fal-auto-subtitle`, `topaz-video-upscale` and `bytedance-video-upscale` are the post-processing models named in the QuickDesign skill's UGC video pipeline for talking-avatar videos. The first adds new captions to a video that has already been rendered and is for post-processing only. The other two are upscalers for a generated video that is too low-resolution, and either one is run after the final concat, the step that joins the segments together.